**How to start a Zoom Video SDK session on Windows**

These steps follow the "SDK Architecture Pattern" guide in the partner-built Zoom plugin (anthropics/knowledge-work-plugins on GitHub). They assume that `sdk` points to the `IZoomVideoSDK` object and that `MyDelegate` is your subclass of `IZoomVideoSDKDelegate`, the interface through which the SDK delivers event callbacks.

1. Register the delegate before joining. The guide's order is `addListener`, then `initialize`, then `joinSession`.

```cpp
sdk->addListener(new MyDelegate());
```

2. Initialize the SDK. Fill a `ZoomVideoSDKInitParams`, setting the domain to `L"https://zoom.us"` and the video raw data memory mode to the heap option.

```cpp
ZoomVideoSDKInitParams initParams;
initParams.domain = L"https://zoom.us";
initParams.videoRawDataMemoryMode = ZoomVideoSDKRawDataMemoryModeHeap;
sdk->initialize(initParams);
```

3. Join the session. A `ZoomVideoSDKSessionContext` carries the session name, the user name and a JWT token. The guide turns off audio connection at this point so that audio is connected later, in `onSessionJoin`.

```cpp
ZoomVideoSDKSessionContext context;
context.sessionName = L"my-session";
context.userName = L"Bot";
context.token = L"your-jwt-token";
context.audioOption.connect = false;  // Connect audio in onSessionJoin
sdk->joinSession(context);
```

4. Start media inside `onSessionJoin`, the callback where it is safe to do so. Start audio and video through their helpers, then subscribe to your own video by going from the session to the local user to that user's canvas.

```cpp
void onSessionJoin() override {
    sdk->getAudioHelper()->startAudio();
    sdk->getVideoHelper()->startVideo();

    IZoomVideoSDKUser* myself = sdk->getSessionInfo()->getMyself();
    myself->GetVideoCanvas()->subscribeWithView(selfHwnd, aspect, resolution);
}
```